**Roles served by the Commercial Counsel plugin**

The Commercial Counsel plugin in Anthropic's claude-for-legal repository names four roles and their primary workflows. Commercial counsel use it for vendor agreement review, escalation routing and stakeholder summaries. Contracts managers and paralegals handle NDA triage, renewal tracking and first-pass review. Procurement gets renewal awareness and receives stakeholder summaries. Sales and business development (BD) use self-serve NDA triage before pinging legal.